After two calls with prospective buyers, a startup founder named Dele noticed that both asked for offline access. He is ready to tell his co-founder that customers need it and to reshuffle the quarter around it.

Claude, working under the synthesize-research skill from Anthropic's product-management plugin, is told to be explicit about confidence levels, meaning how much trust a finding deserves given its evidence. The skill states the threshold case plainly: "A finding from 2 interviews is a hypothesis, not a conclusion." Dele's observation fits that description exactly, so a synthesis would present offline access as something still to test. The same skill explains how to test it: interviews generate hypotheses, while surveys and analytics check them at scale by showing how much and how many. It also rates multiple sources above a single source when judging the strength of evidence.